**Q: Say an asset-comps analysis subtracts a placebo rate from a drug's response rate. I believe the two rates get citations but the difference doesn't. Have I got that right?**

You have. The asset-comps writing style guide in Anthropic's anthropics/life-sciences repository says that for a mathematical calculation performed from cited data, you "cite the inputs, not the calculation." So the two rates carry links and the computed difference does not. Calculations are one of three things the guide says not to cite. The other two are general medical knowledge, for which its example is "Phase 3 trials are larger than Phase 2", and the writer's own analytical interpretations.